**Auto mode consent in Claude Code 2.1.152**

Auto mode in Claude Code stopped requiring opt-in consent in version 2.1.152, released May 27, 2026. Before that release, a user had to give consent to opt in to auto mode. The release listed the removal of this requirement among its changes to existing behavior.